`bedrock.WithLoadDefaultConfig` in Anthropic's Go SDK and `BedrockBackend.fromEnv()` in the Java SDK both configure a Claude client for Amazon Bedrock (`bedrock-runtime`) using the default AWS credential provider chain.

```go
client := anthropic.NewClient(
	bedrock.WithLoadDefaultConfig(context.Background()),
)
```

```java
AnthropicClient client = AnthropicOkHttpClient.builder()
    .backend(BedrockBackend.fromEnv())
    .build();
```

With either client, the model ID `global.anthropic.claude-opus-4-6-v1` targets the global endpoint, which routes dynamically. That model is numbered 4.6, so it doesn't support API version `2026-10-21` on Bedrock. The latest SDK sends that version by default and can draw a 400 error, so pin an SDK version from before it.